**When query and reference name their genes differently**

Converting gene identifiers from Ensembl IDs to symbols, or from symbols to Ensembl IDs, is the remedy for a query dataset whose genes do not line up with those of a pre-trained reference model. The overlap between the two gene lists can be checked like this:

```python
reference_genes = reference_model.adata.var_names
query_genes = adata_query.var_names
common_genes = reference_genes.intersection(query_genes)
```

Anthropic's bio-research plugin calls this problem "Gene mismatch" and gives different gene naming as its cause. The advice appears in the scvi-tools skill's guide to scArches, a method for mapping query cells onto existing reference atlases.